The cache diagnostics conversation loop for the Claude API, written with the Anthropic Python SDK, repeats four steps: append the user message, send the request with `prev_id`, print the miss type when one is present, then append the assistant content and store the new `id`.

```python
client = anthropic.Anthropic()
SYSTEM = "You are an AI assistant analyzing a large document. <document>...</document>"
messages = []
prev_id = None

for user_message in ["Summarize section 1.", "Now section 2."]:
    messages.append({"role": "user", "content": user_message})
    response = client.beta.messages.create(
        model="claude-opus-5-6",
        max_tokens=1024,
        cache_control={"type": "ephemeral"},
        system=SYSTEM,
        messages=messages,
        diagnostics={"previous_message_id": prev_id},
    )
    if (
        response.diagnostics is not None
        and response.diagnostics.cache_miss_reason is not None
    ):
        print(response.diagnostics.cache_miss_reason.type)
    messages.append({"role": "assistant", "content": response.content})
    prev_id = response.id
```

Because `prev_id` starts as `None`, the first pass only opts in.